Adding your own request header to all model calls from a self-hosted Claude Managed Agents server is a file-only change, and quoting matters. Write `"true"`, not `true`, and `"0042"`, not `0042`: a bare value that YAML takes for something other than text makes the server decline to start. The rule is to quote each fixed value. The header names and values go in the map `inference.headers`, which by default holds nothing and can't be set through the environment.